**Runbook: application day for an EFS platform on Amazon Bedrock**

Use this runbook when your company, which serves Claude to its own customers through Amazon Bedrock, applies to offer them Enterprise Frontier Safeguards (EFS). One step has a one-hour window, so confirm access before running anything.

**Before the session**

- Your Anthropic and AWS account teams have given you permission to apply as a platform.
- The AWS account is the one for your customers' traffic. It has neither EFS for your own traffic nor zero data retention.
- Your AWS role's permissions include `sts:GetWebIdentityToken` and `sts:TagGetWebIdentityToken`.
- The AWS CLI is version 2.42.0 or later.
- The `ant` CLI is signed in to your Anthropic organization as an Organization Admin.

**Step 1.** Enable outbound identity federation. With it on, AWS can confirm to Anthropic that you own the account.

```bash
aws iam enable-outbound-web-identity-federation
```

**Step 2.** Begin the application and copy the `applicationToken` from the response.

```bash
aws bedrock start-trusted-access-program-account-application \
  --program-identifier anthropic-efs-platform \
  --region us-east-1
```

**Step 3.** Put the token into this link and open it within an hour. Handle the completed link as a secret.

```text
https://portal.anthropic.com/partner-login/aws#applicationToken=<application token>
```

**Step 4.** The link leads to the Verification Portal. Sign in to the Anthropic organization that will hold your user profiles, the records that identify each end customer to Anthropic. Check the organization before continuing, because you can't unlink the AWS account yourself once it is linked.

**Step 5.** Link the AWS account, apply to be a platform, and accept the EFS terms for customer use.